**What does the Conversations & SMS for GoHighLevel plugin actually do in Claude?**

Conversations & SMS for GoHighLevel is a MakeBox plugin listed on the Claude marketplace. It opens any GoHighLevel conversation directly in the chat. From there a user can get a summary of the whole thread and answer the customer by SMS, email or another channel. The same plugin lets the user leave a comment for the team, work with saved templates, schedule messages for later and export the messages of a period. These six jobs, summarizing, replying, commenting, templating, scheduling and exporting, are the conversation features that its listing names first.